`PERF(port):` is a marker defined in the Claude Code Migration Kit's RULEBOOK.md template for translations that are known to be slow but faithful to the original code. The template has the first translation pass optimize for correct translation, not performance, so such translations are acceptable. The agent marks the site with `PERF(port):`, adds one line on what the fast version would be, and moves on.